Listing a tool as enabled in `configs` does not, by itself, shut off the other tools of a Model Context Protocol (MCP) server, because `enabled` defaults to `true`. Restricting a Claude Messages API request to a few named tools through the beta MCP connector also requires `enabled: false` in the `default_config` of the `mcp_toolset`. A disabled default plus explicitly enabled tools is the allowlist pattern:

```json
{
  "type": "mcp_toolset",
  "mcp_server_name": "google-calendar-mcp",
  "default_config": { "enabled": false },
  "configs": {
    "search_events": { "enabled": true },
    "create_event": { "enabled": true }
  }
}
```